`resource:` and `api_key:` are the constructor arguments that configure `Anthropic::FoundryClient`, the Microsoft Foundry client included in the main `anthropic` gem of the Anthropic Ruby SDK.

```ruby
foundry = Anthropic::FoundryClient.new(
  resource: "your-resource",
  api_key: "your-api-key"
)
```

With Microsoft Entra ID, `azure_ad_token_provider:` is passed where `api_key:` would go. The environment variables `ANTHROPIC_FOUNDRY_RESOURCE` and `ANTHROPIC_FOUNDRY_API_KEY` are the alternative to passing the resource and key as arguments.